Download restrictions for remote sessions tighten in a running Claude Desktop app without a relaunch, but they loosen only after one. If a profile, a policy, or Claude Code's managed settings arrive on the device, the very next download is handled as `limited` instead of `all`. Clearing all administrator signs from the device changes nothing until the app launches again. Both behaviors apply when the `remoteFileDownloads` key is unset.